# Code review: a Claude for Government reporting job in Python

The Python job under review reads usage from the Claude for Government Analytics API and forwards events from the Compliance API to a log tool. These are its settings:

```python
ASSUMED_PAGE_SIZE = 20   # default rows per page
analytics_params = {}    # no limit sent
USE_OLD_WEB_COMPLIANCE_ADDRESS = True
```

**Comment 1: the assumed page size is out of date.** Release 2026.12.02.1 changed the default page size of the Analytics API. A request that sends no `limit` now gets up to 1,000 rows a page instead of 20. Any logic built on `ASSUMED_PAGE_SIZE` no longer matches what the API returns. Either handle pages of up to 1,000 rows or send `limit` yourself:

```python
analytics_params = {"limit": 20}
```

**Comment 2: the old Compliance API address fails.** A breaking change in release 2026.11.24.1 made the old Compliance API address of Claude for Government Web return a `410` error. Before that release it returned an empty list of events, so this job could have looked healthy while it collected nothing. Move the log tool to the current Compliance API, and create a new key for it, since the move requires one. The same advice applies to a SIEM (security information and event management) tool.

**Comment 3: part of this job may be unnecessary.** If the goal is a usage spreadsheet across organizations, look at the tenant portal first. Release 2026.12.02.1 added an **Analytics** page there, in beta, with usage for every organization in the tenant, estimated spend on self-managed seat tiers, totals for the selected organizations, and CSV downloads. Release 2026.12.04.1 made it open on the last 30 days of usage when you reach it from the menu.